# How to follow a regulatory change with the `regulatory-legal` plugin

Anthropic's Claude for Legal repository (anthropics/claude-for-legal) includes a plugin called `regulatory-legal`. Its agents can be used in sequence, from spotting a change to proposing new policy text. One workable order follows.

**1. Find out what is new.** The Reg Feed Watcher is a scheduled agent that polls regulatory feeds and writes the Monday-morning digest. To avoid waiting for the schedule, run the On-demand Reg Check, which checks the feeds now and reports what is new since the last check:

```
/regulatory-legal:reg-feed-watcher
```

**2. Compare the change with existing policy.** Policy Diff takes one specific regulatory change and diffs it against the indexed policy library:

```
/regulatory-legal:policy-diff
```

**3. See what remains open.** Gap Tracker lists the gaps that have been flagged and not yet closed:

```
/regulatory-legal:gaps
```

**4. Propose a fix.** Policy Redrafter produces a marked-up redraft that closes a gap. The redraft goes to the policy owner as a proposal for review, and the agent does not edit the source documents directly:

```
/regulatory-legal:policy-redraft
```

**5. Handle proposed rules.** For an NPRM (notice of proposed rulemaking), the NPRM Comment Tracker reviews open comment periods, logs decisions and tracks deadlines:

```
/regulatory-legal:comments
```

Anthropic's README for the repository states that every output from these plugins is a draft for attorney review and is not legal advice. The attorney using the plugin is responsible for the legal positions taken in the work product.